**Q: So I've been working through the Claude Enterprise rollout course on Claude Academy and just finished "Adoption signals". Is there anything left that ties it together, or covers what happens when a new product shows up?**

There is one more part. "Deploying Claude Enterprise with confidence" finishes with a part named "Your rollout", which comes directly after Visibility, the part containing "Adoption signals". It holds two lessons. "How the decisions connect" comes first, and "When a new product arrives" comes second. That second lesson is the last one in the course, and the course quiz follows it.